The pitch-deck skill's formatting standards, part of Anthropic's Pitch Agent plugin, give four steps for pasting a chart from Excel into a pitch deck. Paste the chart only, without its source data tables. Resize it to fill the designated area so that it does not appear as a tiny thumbnail. Maintain the aspect ratio so the chart is not distorted. Verify that axis labels, legends and data labels are legible.